The head of a people team has been asked to say how many hours her staff might get back from an AI assistant. She has no data of her own yet and goes looking for another personnel department that has put a number on it.

Anthropic's case study of Jamf reports about 838 estimated hours saved per month from the HR department's 21 implemented Claude use cases alone. The figure is an estimate, and it covers one department: 15 additional Jamf departments were still completing their documentation at the time. HR led the company with those 21 implemented use cases and had a pipeline of 55 more. When she quotes the number, she should describe it as HR's estimated monthly saving at Jamf during its Claude Enterprise rollout, and not as a company-wide total.